**Zoom raw data on Linux, Windows and macOS compared**

The Raw Recording guide in the partner-built Zoom plugin for Claude, found in Anthropic's knowledge-work-plugins repository, gives three platforms "Primary" support for raw recording: Linux, Windows and macOS. It rates iOS and Android "Light" and lists no native support for Web. All five rated platforms work through the Zoom Meeting SDK or Video SDK. The three desktop examples differ in language and in how a subscription is made.

The Linux example is in C++. It obtains the recording controller from the meeting service, starts raw recording, and then passes delegate objects, the developer's own classes that receive the data, to two helpers.

```cpp
auto recCtl = m_meetingService->GetMeetingRecordingController();
recCtl->StartRawRecording();
GetAudioRawdataHelper()->subscribe(new AudioRawDataDelegate());
GetRawdataRendererHelper()->subscribe(userId, RAW_DATA_TYPE_VIDEO, new VideoRawDataDelegate());
```

Windows shares the Linux API, and the guide says to subscribe to raw data after joining the meeting. Its example adds one call that the Linux example lacks: it sets the video resolution to `ZoomSDKResolution_720P` on the renderer helper before the video subscription.

```cpp
auto* pRawDataHelper = GetAudioRawdataHelper();
pRawDataHelper->subscribe(new AudioRawDataDelegate());

auto* pVideoHelper = GetRawdataRendererHelper();
pVideoHelper->setRawDataResolution(ZoomSDKResolution_720P);
pVideoHelper->subscribe(userId, RAW_DATA_TYPE_VIDEO, new VideoRawDataDelegate());
```

For macOS the example switches to Swift and uses a single raw data controller for both media types. Closures take the place of delegate classes: one receives PCM audio, and the other receives YUV frames for a chosen user.

```swift
let rawDataCtrl = ZoomSDK.shared().getRawDataController()

rawDataCtrl?.subscribeAudioRawData { audioData in
    let buffer = audioData.getBuffer()
    let length = audioData.getBufferLen()
}

rawDataCtrl?.subscribeVideoRawData(forUser: userId) { videoData in
    let width = videoData.getStreamWidth()
    let height = videoData.getStreamHeight()
}
```